The head of partnerships at a legal-research firm wants the company itself, apart from any one of its connectors, recognized in Anthropic's directory. She had read that a listing's badge can't be applied for and assumed nothing could be requested at all.

An organization can ask for Verified status for itself. This status is separate from the Verified label on a connector listing, which has no application. To make the request:

1. Open the developer portal at claude.ai/directory/manage and go to the **Submissions** page.
2. Select **Help and appeals**.
3. Select **Request verified**.

The request has two requirements, a paid plan and a proven domain, so the firm should have both in place. The decision is made by a person at Anthropic.